**Ways to add an MCP server to Claude Code**

*Q: Is `claude mcp add` the only way to get an MCP server into Claude Code?*

A: No, it's one of four. An MCP server is a program that supplies Claude with tools, prompts, or resources over MCP (Model Context Protocol), and Claude Code accepts servers through these routes:

- the `claude mcp add` CLI subcommand
- an entry in `.mcp.json`
- a plugin, which is an installable bundle that can include MCP servers
- a claude.ai connector, meaning a server added to your claude.ai account

Connectors show up in `/mcp` next to your locally added servers when you sign in to Claude Code with that claude.ai account.